**Promptfoo**

Promptfoo is an open source LLM evaluation toolkit, and it is the tool that the Claude Cookbook guide "Summarization with Claude" uses to evaluate summaries. The guide presents it as the step beyond a Jupyter Notebook. A notebook is a great place to begin prompt engineering, but once datasets get larger and prompts more numerous, it becomes important to rely on tooling that scales with the work.